Moving an application to a different Claude model can change how its reasoning setting behaves, even when the request keeps the same value. The setting in question is the `thinking` field of the Claude API, which configures whether and how Claude reasons before answering, and what a value does is model-dependent. Timing matters too when tools are involved. A change to the field between a tool call and its result produces no error, but the API serves that request with thinking off and cached messages miss.